The Python SDK request below contains no instruction about checking saved files, yet such an instruction still ends up in the system prompt:

```python
import anthropic

client = anthropic.Anthropic()

message = client.messages.create(
    model="claude-opus-5-6",
    max_tokens=2048,
    messages=[{"role": "user", "content": "Continue the migration plan."}],
    tools=[{"type": "memory_20250818", "name": "memory"}],
)
```

The Claude API supplies the text because the memory tool, which stores files across sessions, appears in `tools`. What it adds begins "IMPORTANT: ALWAYS VIEW YOUR MEMORY DIRECTORY BEFORE DOING ANYTHING ELSE." and continues with a "MEMORY PROTOCOL". Sending that text from the application is unnecessary.